**A `nil` where the job's ID should be**

A crossword publisher's Ruby app has an agent vet thousands of clues in background jobs. One morning the handler crashes while looking up a job record, because an error event arrived with no ID.

In Claude Managed Agents (beta), such a job is a workflow run, the execution of a program that the agent wrote to run many agents. Every `workflow_run.*` event includes `workflow_run_id`, with values like `wrun_…`. It is empty in exactly one case: a `workflow_run.error` sent when no run was created. The Ruby handler should log that event and skip the lookup, since nothing started.

| Language | Field | Empty value |
| --- | --- | --- |
| JSON | `workflow_run_id` | `null` |
| Ruby | `workflow_run_id` | `nil` |
| Python, Rust | `workflow_run_id` | `None` |
| Java | `workflowRunId` | `Optional.empty()` |
| Go | `WorkflowRunID` | `""` |

PHP names the field `workflowRunID`, and C# names it `WorkflowRunID`.